Claude for iOS and Claude for Android must be on a recent version for voice mode, the feature for spoken conversations with Claude, to work. When a message tells you to update the Claude app to use voice mode, install the update and try again. If your organization manages the app, ask your IT team to do the update. In CarPlay, or on a very old release of the app, the error may be a different one.